**Surely deleting a memory leaves nothing in the version log? I assumed Managed Agents only snapshots writes.**

Deletion is one of the mutations that get recorded. In Claude Managed Agents, each memory version (an immutable `memver_...` snapshot of one mutation to a memory in a memory store) has an `operation` field, and it holds one of three values: `created`, `modified` or `deleted`.

Because `operation` is also a filter on ListMemoryVersions, a single request can show only the removals:

```http
GET /v1/memory_stores/{memory_store_id}/memory_versions?operation=deleted
anthropic-version: 2026-10-21
anthropic-beta: agent-memory-2026-07-22
x-api-key: <key>
```

Swap in `created` or `modified` to see the other two kinds. The `anthropic-beta` value above is the one that memory store endpoints use.